**Granting the service logon right with Intune or another MDM**

Windows devices managed through Intune or a different MDM can give Claude Desktop's virtual machine its service logon right through an MDM setting. The value to add is `*S-1-5-83-0`: an asterisk followed by the SID of the built-in group `NT VIRTUAL MACHINE\Virtual Machines`. It goes into Microsoft's UserRights Policy CSP, in the setting named `UserRights/LogOnAsService`. Check the operating system first, as the versions Microsoft lists for it are Windows 11, version 24H2 and later, and Windows 11, version 22H2 with KB5053657 and later.